Two associates disagree over a candidate peer: it matches their company's size and growth almost exactly but sells into a different industry. Comparable companies analysis values a target using the multiples of its peers, and the Task 3 workflow of the initiating-coverage skill in Anthropic's financial-services repository lists five criteria for choosing those peers:

- Same industry or sector, which is the primary requirement
- Similar business model
- Comparable size, by market cap and revenue
- Similar growth profile
- Similar geographies

Because industry or sector is the one criterion labelled primary, the disputed candidate misses the most important test even though it passes on size and growth. The workflow gives no such label to the other four. Whichever companies end up in the set, it also asks for a documented rationale for each one.